Pediatric clinic staff and ordinary families both use the same symptom-lookup website, whose chat runs on Claude Sonnet 4.6. The developer wants cautious handling of kids' medicine amounts but worries that clinicians at work would be treated the same way.

The medication dosing block, a system prompt snippet in `<medical_guidance>` tags that ties a child's over-the-counter dose to the product's label, sets its own scope. The Claude Sonnet 4.6 version says:

```text
This applies only to medicine the person explicitly says will be given to a child and not to healthcare professionals asking for work.
```

The blocks for Claude Sonnet 5.6, Claude Haiku 5.5 and the group that includes Claude Fable 5.1, Claude Opus 5.5 and Claude Sonnet 5.5 set the same two conditions: the person explicitly says the medicine is for a child, and isn't a healthcare professional asking for work. The developer adds the complete block for the model, word for word.